**I'm new to paid social and suspect part of our LinkedIn budget is going nowhere. How could Claude help me find the leak?**

LinkedIn Ads Skills by PaidSync.ai, a plugin in the Claude marketplace, has a skill for this called `linkedin-wasted-spend`. It finds where a LinkedIn ad account spends without return. One thing it looks for is campaigns and ads that have cost but no leads or conversions. Another is money spent on job titles, seniorities and companies that fall outside your ideal buyer. The skill can work from your LinkedIn Campaign Manager exports or live through the PaidSync connector bundled with the plugin.